**Admin and session events in the Claude Console**

The Admin role in the Claude Console can send events to sessions, provided those sessions are active. Active here means non-archived, so the permission does not extend to sessions that have been archived. Among the Console's six roles, Admin is the one for which this permission is listed.